**Q: My loop waits for a Claude batch's status to turn "completed" and it just hangs. Which string should I be comparing against?**

Compare against `"ended"`. That is the `processing_status` value that signals a finished batch in the Message Batches API. The loop also has to fetch a fresh copy of the batch on each pass, which the Anthropic Python SDK does through `client.messages.batches.retrieve`:

```python
import time

while True:
    batch = client.messages.batches.retrieve(message_batch.id)
    if batch.processing_status == "ended":
        break
    time.sleep(60)
```

The `time.sleep(60)` call spaces the checks 60 seconds apart, which is one example interval. Most batches complete within 1 hour and the maximum is 24 hours, so allow the loop to run that long.